Timing decides how this kind of refusal is charged. Once the API has started replaying the block that a paused turn left incomplete, a refusal of the resuming request is billed at the rates for a refusal partway through the response, no matter which refusal category is involved. The bill covers the input of the request plus whatever new output was produced. This rule belongs to Resumable Messages, a beta feature of the Claude API.